**A quiet `mcp-proxy` log after renewal: two cases**

The `mcp-proxy` log of a Claude Enterprise MCP tunnel can show neither `TLS certificate reloaded` nor a failure after you renew your own server certificate. What to do depends on how the files arrived:

- **Docker Compose, files replaced with `mv` or `install`:** create both containers again. They start with the new files.
- **Anything else:** the proxy never saw the files, so verify that you wrote them to this install.